**When command output in a Claude Code skill contains `` !`...` ``**

Suppose a Claude Code skill contains `` !`gh pr view --comments` `` and one of the fetched comments happens to include text shaped like `` !`git status --short` ``. Claude Code does not run that second command; it reaches Claude as ordinary text inside the comments. The same holds for a script that prints a placeholder on purpose in the hope of chaining commands. The cause is that dynamic context injection makes one substitution pass over the original file and never re-scans the output it inserts.